Before every client pitch, Devon prints his talking points and props his phone up as a timer, then guesses which slide comes next. His decks are made with Claude Slides, which builds presentations in a conversation with Claude, and it already covers this routine.

Present plays the deck full screen from inside Claude, so he doesn't need another program to show it. For the printout and the phone, the replacement is Present with speaker notes. It opens a second window containing his notes, a clock, and both the current slide and the next one. That option depends on the deck having notes. Devon first asks Claude to write speaker notes, or types them under each slide, and then chooses Present with speaker notes when the pitch begins.